Three teams at Hussein Nel's company run agents against one memory store, each team with its own API key. A shared note was overwritten, and the author recorded on the change names no team's key:

```json
"created_by": {
  "session_id": "sesn_011CZkZAtmR3yMPDzynEDxu7",
  "type": "session_actor"
}
```

In the Claude API's beta List Memory Versions results, a `session_actor` in `created_by` is an agent that wrote through the store's mounted filesystem at `/mnt/memory/`. It names the session itself, not the user or API key that started it, and the version doesn't record the key that created that session. The field therefore shows who made the change, not who is ultimately responsible for it.

Hussein's next step is to retrieve the session with that `session_id`, which tells him more about where the change came from.